**Why would I make a brand-new workspace for CMEK? Seems like extra work when any workspace should do.**

Not every workspace qualifies, and an old one isn't the best choice. On Claude Platform, a customer-managed encryption key (CMEK) must be attached to a workspace that retains data, so check that condition first.

A new workspace is the ideal target because attaching your key doesn't bring existing data under it. Whatever the workspace already holds stays under Anthropic's key. Starting from a new workspace avoids having older data left under Anthropic's key. Settle the choice before you make the Admin API attach call, since attaching a key can't be undone.